**Finding stderr output from a watch with no events**

A watch can reach its expiry without a single event even though its command produced stderr output. Claude Code 2.1.326, released on November 16, 2026, started notifying Claude in that case and pointing it to the file where the output was stored. The notice was added as an improvement to Monitor.